**Laying out token files for a Linked billing back end**

Plan on two token files, not one, when deploying Linked billing (beta; it charges Claude API requests to customers' organizations). The reason is audience: the JWT presented to `auth.claude.com` and the JWT that federates the operator service account normally can't share the same one. The former, the client assertion, goes in the file named by `CLIENT_ASSERTION_FILE`. The latter, the federation JWT, goes in the file named by `ANTHROPIC_IDENTITY_TOKEN_FILE`.